Hana looks after a university's Windows fleet. Some machines have never had Claude Desktop, while others received the standard package last term, and now the whole lab is moving to a network that can't reach `downloads.claude.ai`. She is tempted to push the same install command everywhere.

With the offline installer for Claude Desktop on third-party (3P), the two groups need different handling. On Windows devices without the app, she provisions the offline package for all users. On Windows devices that already have the standard package, she follows the procedure for replacing the standard package with the offline package, which starts by listing the installed and provisioned packages in an elevated Windows PowerShell session and then depends on the versions found.